**I'm building a commercial app on the Agent SDK. I planned to authenticate it with my Claude subscription login, since that's how I use Claude Code. Is that the right approach?**

No, use an API key. Developers who build products or services that interact with Claude's capabilities, including those built on the Agent SDK, should use API key authentication through Claude Console or a supported cloud provider. The OAuth login tied to a Claude subscription is designed for ordinary use of Claude Code and other native Anthropic applications. Anthropic also doesn't permit routing requests through Free, Pro, Max, or Ultra plan credentials on behalf of your users. If you aren't sure which authentication methods are permitted for your use case, contact Anthropic sales.